A commodities quant has a deep study under way that will take careful work, and in the middle of it a portfolio manager asks him a small question about a different dataset. He wonders whether he has to stop one job to handle the other.

According to Anthropic's guide "The AI Investment Firm", quantitative researchers often run several Claude Code sessions in parallel. They use Claude Code for quick answers and also for long, careful analysis. The guide mentions this habit as part of exploring and backtesting signals, where Claude Code works inside the research codebase with a standing brief on the data catalog, the backtester and the coding conventions. Following that pattern, the quant can leave the long analysis running in one session and open a second session for the portfolio manager's short question.